**Question:** Command to build the Claude add-in manifest for Excel, Word and PowerPoint?

**Answer:** In the claude-for-msft-365-install plugin, run the `build-manifest.mjs` script with the host argument `office` and the output file `manifest.xml`, then add your configuration as `key=value` arguments:

```bash
node "${CLAUDE_PLUGIN_ROOT}/scripts/build-manifest.mjs" office manifest.xml \
  gcp_project_id=<value> \
  gcp_region=<value> \
  auto_connect=0 \
  ...
```

The `office` host covers Excel, Word and PowerPoint in one file. Here `gcp_project_id` and `gcp_region` are two of the keys used for Vertex, and `auto_connect=0` makes users see the prefilled connection form first instead of landing straight in chat. The trailing `...` stands for whatever other keys your cloud path needs.